A Python script that started a rubric-graded outcome in Claude Managed Agents (beta) can later learn which outcomes the grader accepted, without streaming. It fetches the current session by ID, walks the evaluation entries, and compares each result:

```python
session = client.beta.sessions.retrieve(session.id)
for ev in session.outcome_evaluations:
    if ev.result == "satisfied":
        print(ev.outcome_id)
```

Every entry offers `outcome_id` and `result`. The two Python SDK pieces at work are the `client.beta.sessions.retrieve` method and the `session.outcome_evaluations` list.